**Briefing: Kindora's Results and Direction**

**Subject.** Kindora is a company co-founded by Justin Steele that uses Claude to help nonprofits identify funders. The figures below come from Anthropic's customer case study.

**Adoption.** The case study counted 328 nonprofits on the platform within months of the beta launch. That beta opened in August 2025 and drew 50 signups in its first week, and the total reached 200 by the time the beta period ended that fall. From January through March 2026, monthly signups roughly doubled.

**Access.** Through Kindora's MCP connector, nonprofits can use the company's funder prospecting tools directly within Claude.

**Outside backing.** Three accelerators accepted Kindora: Camelback Ventures, the Blackbaud Social Good Startup Program and the AWS/Deloitte Social Entrepreneur Accelerator. Camelback's support included a $50,000 SAFE Note investment.

**Expansion beyond grants.** In March, Kindora piloted a feature for engaging individual donors. The pilot ran with Outdoorithm Collective, the nonprofit Steele co-founded. The tool assessed whom to target in the founders' network, Claude generated the campaign outreach, and the campaign raised $101,000 in a single month.

**The co-founder's outlook.** Steele argues that the social impact sector has the most to gain from AI but has been the slowest to engage with it. He holds that people with "a little bit of computational thinking mindset" can build such tools, and he treats the moment as urgent: "The people who are closest to the problem have the best solutions. This window won't be open forever."